# Design note: what the None level leaves reachable in Claude Code cloud sessions

Setting a Claude Code cloud environment's **Network access** to **None** removes outbound access through the session's network. It doesn't cut off every destination, because some traffic never passes through the session's network allowlist. Anyone who designs a restrictive environment should account for these paths, which stay open at **None**, **Limited**, and **Full** alike.

**GitHub.** Sessions reach it through its own separate proxy.

**MCP connectors.** Connectors that you enable in your own environments go through Anthropic's servers. To limit which tools Claude can reach, turn off the connectors you don't need. In a shared environment set to **None**, sessions can start without connectors whose hosts aren't listed.

**Network secret hosts.** An environment can store network secrets, and the hosts listed on them are reachable, except the hosts that never get the secret. With the unified HIPAA configuration applied, an Owner has to allow such a host first.

**Claude Tag domains.** Domains that the organization allows in the **Everywhere** settings at **Organization settings > Claude Tag** are reachable through the agent proxy. This path exists only outside the unified HIPAA configuration.

**The Anthropic API.** Claude Code's own requests get through even at **None**. Calls from your code also bypass the allowlist, except the blocked Claude API calls. Starting the week of December 14, 2026, some calls that your code makes with another organization's credential fail in Anthropic-hosted sessions at **None** or **Limited**. Your Claude Console API keys count as another organization's, because sessions run in your claude.ai organization.